A wind-farm operator feeds years of turbine logs to an agent, and the largest jobs fail. The developer wants to tell "took too long" from "used too many workers" so the operator knows what happened.

With dynamic workflows in Claude Managed Agents (beta), a failed run ends with `workflow_run.status_ended`, `result.type` `"error"`, and a `result.error.type` that separates the limits:

- `timeout_error`: the run's lifetime passed.
- `thread_limit_error`: the run went over its thread limit.
- `unknown_error`: the run went over one of the server's further limits on a workflow.

The first two answer the developer's question directly. The third is ambiguous, because `unknown_error` also appears when the server couldn't continue the run or when the session terminated on an unrecoverable error. It shouldn't be shown as "limit exceeded". The set of types can gain new values, and an unrecognized one counts as a generic failure.